**Questions team members ask after their project is deleted**

An administrator who runs Delete project, a Compliance API endpoint for Claude Enterprise organizations, may hear from the people who worked in that project. These answers cover projects in the new projects experience in claude.ai.

*"The project is gone. Is everything from it gone too?"*
Not necessarily. The call can leave some remote sessions, sessions from before an upgrade from a classic project, some scheduled tasks, published artifacts, local files, uploads and some chats.

*"My scheduled task ran again this morning. Did the delete fail?"*
A running task is not evidence of failure. Deleting the project ends some of its scheduled tasks, and others can keep running. If you own the task, you can delete it yourself in claude.ai.

*"One of our sessions published an artifact. Does it still exist?"*
Yes. Artifacts that the project's sessions published remain after the delete.

*"What about the files a session wrote to my laptop?"*
They stay. Files that sessions left on users' computers are not removed, and neither are files left on self-hosted runners.

*"I attached a spreadsheet to a message in the project. Was it deleted?"*
There are two files to think about. When you attach a file to a message in a project, the project holds a copy of its own. Deleting the project, or deleting only that copy with the Delete file endpoint, can leave the file that you uploaded.

*"Who can make these delete calls?"*
A caller needs a Compliance Access Key (`sk-ant-api01-...`) with `read:compliance_user_data` and `delete:compliance_user_data`. Calls made with an Admin API key (`sk-ant-admin01-...`) return 403 Forbidden.